On the laptop where it was written, a Mac app for remote design critiques starts its camera, microphone and screen sharing without asking anything. The tester assigned to sign off on the release has never seen the system dialogs that ask for access, and she wonders where she should be checking them. The app uses the Zoom Video SDK.

The partner-built Zoom plugin for Claude addresses this in its macOS Video SDK skill, whose important notes include: "Validate entitlement and privacy prompts on clean machines." The prompts relate to one of the skill's prerequisites for such an app, namely audio/video/screen permissions and entitlement checks.

Following that advice, she moves her test off the developer's laptop. She installs the app on a clean Mac, tries the audio, video and screen features, and validates the entitlement and privacy prompts on that machine before she signs off.